Miniproteins have no answer key for whether they resemble proteins that have been given to patients on the properties a developability group computes first. To give a design dossier something to be read against, section 2 of Binder Gauntlet's `backtests.md` lists marketed, clinical-stage and research small proteins with their computed descriptor ranges. A companion question, whether the screen picks out known binders of the target and turns away non-binders, is covered by four controls in the rubric's Part 3 and extended in section 1 with marketed antibodies, published de novo binders and decoys matched by format.